**Someone told me progress updates are stable on the Claude API and only beta on the clouds. True?**

That's mistaken. Progress updates, the short notes that Claude writes between tool calls, have the same beta status on every platform that supports them:

* Claude API
* Claude Platform on AWS
* Amazon Bedrock
* Amazon Bedrock (bedrock-runtime)
* Microsoft Foundry
* Claude Models on Google Cloud (Anthropic managed)
* Claude Models on Google Cloud (Google managed)

Wherever you call from, set `thinking.display` to `"updates"` on the Messages API, use a supported model such as `claude-fable-5-2`, and send the `thinking-display-updates-2026-08-18` beta with each request. On bedrock-runtime, the beta goes in the `anthropic_beta` array of the request body.